The `/hooks` command in Claude Code, Anthropic's agentic coding tool, shows the hooks a user has configured. Version 2.1.286 changed it to open on one list of those configured hooks, grouped by event. As a result, viewing a hook takes one press of Enter instead of the three it took before.